A Claude Tag Bundle credential gives access to its hosts and paths. After it is added to a Bundle, sessions that use that Bundle can reach those hosts and paths with any HTTP method, and Claude Tag adds the credential to the requests. There is an exception in an Anthropic-hosted environment: the behavior does not apply to Claude's fetch tool, or to API requests and Git operations on GitHub.